Listing what an agent wrote to `/mnt/session/outputs/` in Claude Managed Agents (beta) takes more than the session ID. The client calls `files.list` in the Files API with `scope_id=session.id` after the session goes idle, and that use of `scope_id` has a header requirement. (Self-hosted sandboxes have no such output directory.) The header that the listing request must include is `managed-agents-2026-04-01`, the same beta header used on session calls.